A finance director asks the company's lawyer how much work answering an outside lawsuit's document demand will take, and whether the company, a bystander to the case, must pay for all of it.

The burden analysis in the subpoena-triage skill, from the litigation-legal plugin in Anthropic's claude-for-legal repository, helps the lawyer reply. It has Claude consider the custodians implicated, the systems to be searched and the time period. Claude then gives a rough volume estimate on a four-step scale: small, medium, large or extreme.

On cost, the skill notes that third-party responders may have cost-shifting available. That is a possibility, not a promise, and the skill tells Claude to check it against the forum's rule researched at the start of the triage. The lawyer can report the size estimate while treating cost-shifting as dependent on that rule.